AI Fluency for Scientists (beta) on Claude Academy opens with preparation. Its first part, "Lay the groundwork", advises developing a plan for how you will collaborate with an AI, and deciding what data you feel comfortable sharing, before you give it your work. The second part, "Give AI the context and goals it needs", starts from the observation that AIs tend to give generic answers unless they have context about your work.